**Q: My Bedrock agent's memory `configs` list came back empty in Terraform. I assumed it always contains one entry for every memory tool. Is something broken?**

An empty list is a documented result, and that assumption is mistaken. In the `anthropic_beta_bedrock_agent` data source of the Anthropic Terraform provider (public beta), which reads a Managed Agents agent on Amazon Bedrock, `tools.memory_toolset_20261030.configs` holds the entries the request sent. If the request sent no entries, the list is empty. If it sent some, they are listed in the same order the request gave them. The list therefore mirrors the request instead of enumerating all memory tools. The resolved default configuration is reported separately, in the sibling attribute `default_config`.